**Above-grid extension: where the frontier tier belongs**

The above-grid extension is the place that a model × effort cost search gives to the frontier Claude tier, where one exists above the default top row. That tier serves as a quality probe and is not treated as a cost candidate. It has repeatedly priced above the top row's medium-effort cell, and in one measured migration it cost about 7× the eventual winner. The placement is not automatic: a cost-plausibility screen decides for each workload whether it applies.